**The three tiers of the Claude API prompt cache**

A Claude API prompt renders in a fixed order: `tools`, then `system`, then `messages`. Prompt caching follows that order with three tiers, called the tools cache, the system cache and the messages cache. A change invalidates the tier it belongs to and the tiers below it, while anything above survives. A changed parameter therefore does not always mean starting over.

At the top sit the changes that discard all three tiers. Adding, removing or reordering tool definitions does this, and so does switching to a different model. These two are the only changes that force a complete rebuild on every model.

The middle group spares the tools cache and invalidates the system and messages caches. It contains edits to the system prompt content, a change to `speed`, and toggling web search or citations.

The bottom group costs only the messages cache: a different `tool_choice`, a change in images, or a change in message content. An application can therefore vary `tool_choice` from one request to the next and still read its cached tools and system prompt.

Changes to `thinking` or `effort` do not fit neatly into one group, since their reach depends on the model. The messages cache is always lost. On models that render the thinking configuration ahead of tools and system, the tools and system caches are lost as well. The practical rule is to fix thinking and effort settings for each route of an application instead of adjusting them request by request.